The Project Artifact plugin, which publishes tabbed project status pages, has one required tool and one optional tool. It requires the built-in Artifact tool, and that tool needs a claude.ai login. The `gh` CLI is optional, although it is recommended when the project being tracked is based on GitHub.